The Chamelio connector for Claude has three tools for working with the Chamelio agent, Chamelio's AI legal agent. Their names are:

```
ask_chamelio_agent
follow_up_with_chamelio_agent
respond_to_agent_approval
```

They appear in the tool list on Chamelio's Claude marketplace listing. Like every tool in the connector, they run as the signed-in Chamelio user.